AGENTS.md is a file that Claude Code, Anthropic's agentic coding tool, can read for a project's instructions. Support for it was added in version 2.1.277. The condition is the absence of CLAUDE.md: when a project has no CLAUDE.md, Claude Code reads AGENTS.md in its place. The behavior can be changed in `/config`, under the entry "Project instructions".